# When Outlook drafts no longer sound right

A user who wants a different tone in drafts can say so in chat, and Claude answers with a card showing the edit to the writing style guide. Nothing is saved to the guide until the user allows it. Editing the guide by hand in Settings also works, as does rerunning "Learn my writing style". The switch that lets Claude suggest these edits sits under Instructions in Settings and is named "Let Claude suggest improvements". All of this is part of Claude for Outlook, which the Free plan excludes and Pro, Max, Team, Enterprise, and third-party platform users have.